**Briefing: The State-Law Check in `/written-consent`**

*What it is.* Step 4 of the `/written-consent` skill, in the corporate-legal plugin of Anthropic's claude-for-legal repository, confirms the rules that govern action by written consent. Claude is told to look up the state of incorporation in `~/.claude/plugins/config/claude-for-legal/corporate-legal/CLAUDE.md` and research that state's requirements before drafting.

*Questions to answer.*
- Must a board written consent be unanimous, or does the state permit a lower threshold?
- Do directors who do not sign need notice, and on what timing?
- For stockholder consents, do non-signatory stockholders need notice, and when?
- Which signature forms are valid: wet ink, electronic, counterparts?
- Do the company's charter or bylaws displace a default rule? The skill's examples are a higher signature threshold, a different notice window and a restriction on which actions can be taken by consent.

*Standard of support.* Each answer is to cite the controlling statute section, along with any charter or bylaw provision relied on. Because state corporate codes are amended regularly, the skill requires Claude to verify that the rule is current. A rule that has not been confirmed should not be stated as settled, and the uncertainty is flagged for attorney verification instead.

*House positions.* A company may already have recorded its own position on one of these questions in the plugin's CLAUDE.md. In that case Claude is to apply the house position and note the legal backstop that it rests on.

*What the user receives.* The output gains a short "State-law notice" block that summarizes what was confirmed and what was flagged, "so the user isn't left wondering."